Quick start is the shorter of two setup paths in the cold-start-interview skill of Anthropic's legal-clinic plugin (claude-for-legal repository). It takes about 2 minutes and asks the supervising attorney only for the basics: practice area or areas, jurisdiction and supervision model. Working defaults are supplied for client-letter format, IRAC scaffolding for legal analysis, and deadline cadence. Claude writes the plugin's configuration file with `[DEFAULT]` markers on everything the attorney was not asked about.